**Giving a team the same trusted Claude Code setup**

Once a developer trusts a Claude Code setup, the rest of the team can use it too. The setup is bundled into something every teammate can install, and that package is a plugin. Packaging a trusted setup this way is one of the outcomes of Claude Code in Action, a course on Claude Academy.